# Worked Example: A Claude Cowork Task During a Commute

Priya uses Claude on a Max plan, with chat and Cowork combined. She once created a Cowork project from a folder of sales spreadsheets on her laptop. That project moved to her Claude account automatically, but the spreadsheets themselves were not uploaded.

**At her desk.** With Claude Desktop open, she asks Claude to build a quarterly summary from the spreadsheets. The task runs in the cloud. It can read and write her local files because three conditions hold: the desktop app is open, the folder is one she connected, and the access falls within permissions she had already set.

**Leaving.** She quits Claude Desktop and shuts the laptop without stopping the task. A cloud task that has been started can keep running in this situation, although it can no longer reach her local files. Local connectors, and plugins that use them, also need the app open.

**On the train.** Her phone shows a notification that the task needs input. She opens the same conversation in the Claude mobile app, checks progress, answers the question, and redirects the work toward a shorter summary. She also wants figures from another spreadsheet in the folder, but that has to wait, because the file is on the laptop and Claude Desktop is closed.

**At home.** She reopens Claude Desktop, which lets the session reach the connected folder again, and asks for the extra figures. A second phone notification tells her the task has finished, and she picks up the output in the same conversation.